**Our OpenTelemetry collector takes traces from dozens of services. What's a reliable way to pick out the Office agent ones, and can I tell builds apart?**

Filter on the resource attribute `service.name`, which always has the value `office-agent`. It is one of three resource attributes present on every span that Claude's Office agents send to a custom collector. The second, `service.version`, is also fixed, at `1.0.0`, so it won't help you distinguish one build from another. For that, use the third attribute, `git.sha`, which contains the build commit identifier. All three appear on each span type, so the same filter catches root spans and child spans alike.